Claude Quickstarts is a collection of projects kept in the GitHub repository anthropics/claude-quickstarts. Its README describes the projects as designed to help developers quickly get started with building applications using the Claude API. Each individual project is called a quickstart, and each one provides a foundation that a developer can build upon and customize for specific needs. Examples in the collection include a customer support agent, a financial data analyst, and an autonomous coding agent.